**Troubleshooting: looking for Claude Opus 5 information in the wrong place**

*"I opened the system card to find the instructions Claude Opus 5 gets on claude.ai."* The document at https://www.anthropic.com/claude-opus-5-system-card is about safety evaluations and deployment decisions for Claude Opus 5. What you are after is the system prompt, the text that instructs the model in Anthropic's own products. For claude.ai and the Claude apps, Claude Opus 5's prompt is published with the system prompts release notes at https://platform.claude.com/docs/en/release-notes/system-prompts/overview#claude-opus-5.

*"My cost sheet uses $5 input and $25 output per million tokens, but our workload is batched and cached."* Those two numbers are only the base prices of Claude Opus 5. The Batch API discounts input and output by 50%. Prompt caching has separate rates: on Claude Opus 5, a 5-minute cache write is $6.25 / MTok, a 1-hour cache write is $10 / MTok, and a cache read is $0.50 / MTok, where MTok means a million tokens. Do not carry the read price over to other models, since it varies by model. Go to https://platform.claude.com/docs/en/about-claude/pricing, the Claude Platform Pricing page, for the full list with its batch discounts and caching rates.

*"I can't tell how an alias relates to a pinned snapshot or to the ID in my config."* Claude Opus 5 is `claude-opus-5` on the Claude API, Microsoft Foundry and Claude Platform on AWS, and `anthropic.claude-opus-5` on Amazon Bedrock. Those values tell you what to send. The workings of IDs, aliases and pinned snapshots are explained on the "Model IDs and versioning" page: https://platform.claude.com/docs/en/about-claude/models/model-ids-and-versions.